**Stream Events (Managed Agents, beta)**

Stream Events is the Claude API endpoint that delivers the events of one Managed Agents session as server-sent events. It is a `GET` request, and the session's id goes into the URL path as the `session_id` parameter. The endpoint belongs to the beta API, and the curl example for it sends the header `anthropic-beta: managed-agents-2026-04-01`. On the Claude API the full address is:

```
GET https://api.anthropic.com/v1/sessions/$SESSION_ID/events/stream
```